Version 2.14.0 of the Anthropic Python SDK (anthropic-sdk-python) was released on 2026-11-24 with three features. It added Google-managed data controls for Google Cloud projects, it added Google-managed data controls for user profiles, and it added support for compliance review cases, notices and items.